A startup founder doing his own books is eager to start writing accounting mappings and is surprised when Claude pauses with a question about how holdings are tracked. The pause comes from Step 2 of the tres-erp-rule-suggestions skill in the TRES Finance plugin. Claude reads `org_info.txt`, the file holding the organization's name, display name and cost basis mode, and determines that mode, which is either `by_wallet` or `by_asset`. The skill calls this "the single most important decision" because it determines the entire inventory rule architecture: inventory rules are conditioned on the wallet in one mode and on the asset class in the other. The step ends with "STOP HERE.", an instruction to confirm the inventory strategy with the user before proceeding, so the founder's confirmation comes before any later step.